**Can I hear what each reply cost as I go? I've got Claude Code set up for my screen reader and expected a price after every answer.**

Claude Code doesn't announce costs turn by turn in screen reader mode. You hear them in the summary it prints when you exit, and the lack of per-turn cost announcements is a known limitation of the mode.

That exit summary starts with the label `Cost:`, and it appears if your account shows costs. Labels in screen reader mode are searchable, so you can look for `Cost:` in your terminal's scrollback after the session ends to read the figure again.